Pydantic validation, as used in the Claude Cookbook recipe "Note-saving tool with Pydantic and Anthropic tool use" (April 12, 2024), checks the input that Claude sends with a tool call against Python models that define the expected schema. The recipe gives its reason for the step: clear models, applied to what Claude returns, add an extra layer of reliability and safety when a chatbot acts on tool calls. In its example the action is saving a note, and the `Note`, `Author` and `SaveNoteResponse` models keep the tool's input and result in line with the schema.